A marketing operations specialist has to load a new campaign and usually receives only the body text, then chases colleagues for everything else. With the email-sequence skill, found in the Marketing plugin of Anthropic's knowledge-work-plugins repository, each email is meant to arrive with seven elements. They are the subject line, the preview text, the email purpose, the body copy, the primary CTA (call to action), the timing, and the segment/condition notes. The email purpose is a single sentence explaining why the email exists and what it moves the recipient toward. Timing says when the message is sent, and the segment/condition notes say who receives it and who skips it. The skill asks for all seven for every email in the sequence, so she can check each draft against that list.